**`remaining` in `task_budget`**

`remaining` is the optional field of `task_budget` that carries a budget remainder over from a prior request. It matters when your own code compacts or rewrites the message history between requests, for example by summarizing earlier messages. The server has no memory of how much budget was spent before that compaction. Passing `remaining` on the next request makes the countdown continue where it left off rather than resetting to `total`. Task budgets are advisory token allowances for an agentic loop, in beta on the Claude API (header `task-budgets-2026-03-13`) for models such as `claude-opus-5-6`.